# How PR Steward limits spending on bot pull requests

PR Steward, a Claude Code feature paid for with usage credits, can attempt fixes on pull requests that another service's bot opens, such as dependency updates. In a github.com repository, a *listed bot* is one named under `bot_authors` in `.claude/skills/steward/SKILL.md`. Every pull request from a listed bot carries a spending limit of its own, and all of PR Steward's sessions on that pull request draw from it.

The default limit is $10. To change it, set the `max_usd_per_pr` key under `steward:` to a number from 5 to 50:

```markdown
steward:
  bot_authors: ["bot:renovate"]
  max_usd_per_pr: 25
```

A new value isn't immediate. It can take up to five minutes to apply, and a particular pull request picks it up the next time PR Steward starts there.

This limit works alongside others. The repository's spend cap and the organization's limits still apply. When a session begins, it starts with the lower of two amounts: the spend cap, or whatever remains of the pull request's limit. Code Review is a further cost to account for. Where reviews run after every push, a push from PR Steward can start a review, and that review has its own cost.

Once a pull request reaches its limit, PR Steward stops working on it and posts a comment saying so. The stop isn't exact, because spend can pass the limit before PR Steward halts. The limit also isn't final: a person with write access can start PR Steward on the pull request again, and it then has the full limit available.